When a user closes a preview tab in Sofia's editor, updates about that file keep arriving from the server, and her code simply throws them away. She would like the server to stop sending them. Her editor connects to some servers over HTTP and launches others locally over stdio.

In the Model Context Protocol (MCP), version 2026-07-28, the stream opened by a `subscriptions/listen` request ends when the client cancels it, and the method depends on the transport. On HTTP, the client closes the SSE stream. On stdio, the client sends `notifications/cancelled` referencing the ID of the `subscriptions/listen` request.

Sofia stores each subscription's request ID with its tab. Her close handler now has two branches: for an HTTP server it closes the SSE stream, and for a stdio server it sends `notifications/cancelled` referencing the stored ID.